An account manager wants the customer's copy of a failure report cut down to a few reassuring paragraphs. A colleague in quality asks how much can go before the report stops being useful.

The root-cause-capa skill in Anthropic's Claude for Manufacturing plugin holds that "Redaction is not summarisation". Sanding off anything uncomfortable, it says, produces a document that says nothing and satisfies no one. When an internal 8D problem-solving report is redacted, the customer version keeps:

- the requirement that was violated
- the condition found, with its measurements
- the affected quantity, and the containment across the locations that touch the customer
- the root cause, with its confidence
- the corrective and preventive actions
- the dates

The pass removes only information the customer should not have, such as costs or personnel names, so the account manager's short version would not meet the skill's rule.